**Q: We reach Sonnet on Bedrock through an inference profile ARN. My understanding is that Claude Code now sends that setup a shorter system prompt. Correct?**

Yes. Claude Code 2.1.312 changed Bedrock, Vertex, Foundry and Mantle (Amazon Bedrock's Mantle endpoint) to use the shorter system prompt for model names that Claude Code doesn't recognize. Custom deployment names and inference profile ARNs are the changelog's examples of such names. The change applies even when the unrecognized name fronts Sonnet or Haiku, so the model behind your ARN doesn't exempt it. To keep the full prompt, set:

```
CLAUDE_CODE_SIMPLE_SYSTEM_PROMPT=0
```